**Q: Base URL for Zoom SCIM2? And is there a machine-readable spec?**

Requests to the Zoom SCIM2 API go to `https://api.zoom.us`, according to the SCIM2 reference in the Zoom Plugin, a Claude plugin in Anthropic's knowledge-work-plugins repository. Endpoint paths such as `/scim2/Users` and `/scim2/Groups` sit under that base URL. A machine-readable spec does exist: the reference names the OpenAPI JSON at https://developers.zoom.us/api-hub/scim2/methods/endpoints.json as its canonical source. Authentication details are kept separately, in the `authentication.md` file alongside the SCIM2 reference.